On his first day at a travel startup, Diego receives a laptop with `ANTHROPIC_API_KEY` already set. He hasn't signed in to the company's organization yet and wonders whether Claude Code will run at all.

The laptop's managed settings list the company's Enterprise Admin Console organization in `allowedAdminConsoleOrgUUIDs`, with `forceLoginOrgUUID` and `forceLoginMethod` removed. The list requires Claude Code 2.1.336 or later. On such a computer, Claude Code uses `ANTHROPIC_API_KEY`, `ANTHROPIC_AUTH_TOKEN`, or `apiKeyHelper` in two cases: while a developer has never signed in, and after the developer has run this command:

```
claude auth logout
```

The exception is a computer whose managed settings also set `enforceAnthropicSignIn`. Diego's laptop doesn't set it, so Claude Code uses his key. A sign-in that has ended is a different state: Claude Code then doesn't start, even with a key.